**Adding a tool the snapshot doesn't name**

Suppose an owner's preferred tool is neither connected nor on the list of connectors for the one-page snapshot in Anthropic's small-business plugin. The list marks tested paths and is not a limit, so Claude is instructed to offer the `build-connector` skill. After the connection is made, the new tool counts as one more optional connector, with the same approval gates as the rest. The skill that gives this instruction is business-pulse.